A language-learning app has Claude Fable 5.1 write short stories and produce audio clips through the code execution tool. A developer has a ticket to write a post-processing step that marks these outputs as machine-made.

Claude Platform already applies marks of its own. As announced on September 1, 2026, text generated by Claude Fable 5.1 and Claude Mythos 5.1 carries Anthropic's text watermark, which covers the stories. Supported image, video, and audio files that Claude produces through the code execution tool carry C2PA Content Credentials when they are retrieved through the Files API on the Claude API. The clips are therefore marked if their file type is supported and the app fetches them that way.

There is nothing to switch on. Marking requires no changes to requests or to response handling.